**Beginner question: where does the reference for Claude's Rust library live? The guide's feature table doesn't look exhaustive either.**

The reference for the Anthropic Rust SDK is on docs.rs, at https://docs.rs/anthropic. You read the table correctly: the SDK's documentation page shows only some of the Cargo features, the switches that add optional parts to the crate. It names `admin`, `schemars`, the five cloud platform features (`bedrock`, `aws`, `vertex`, `google-cloud`, `foundry`), `opentelemetry-0_33`, `test-util` and `native-tls`. The docs.rs reference lists the others. When you find one that you need, enable it the usual way:

```bash
cargo add anthropic --features <feature>
```

The same reference shows the OpenTelemetry setup under `telemetry`. The SDK is in beta.